**Can Claude Code's dataviz skill check text contrast with APCA, or is it WCAG only?**

It accepts APCA. Claude Code 2.1.309 (October 22, 2026) updated the bundled dataviz skill to take APCA as a text-contrast measure, with one exception: it keeps WCAG 2 ratios where AA conformance is required. The skill's palette validator scripts gained a function for the measure:

```
apca(text, background)
```

That release also had the skill say whether a label placed inside a colored chart fill should be white or near-black. For a bar chart with values printed inside the bars, the skill names which of those two label colors to use.